After an account moves to the unified Claude experience, an unfinished Cowork task can be opened and picked up as before, and the connectors, skills, artifacts, and files from Cowork come along. There's no separate mode to select first, since any conversation offers Cowork's features, subject to the unified experience's limits. One such limit is that **Search** leaves out older Cowork tasks. To find them by name, use the list that holds chats and Cowork tasks together, which is **Recents** (claude.ai/chats).